Inconsistent 400s are possible on Claude Sonnet 5.5 when an application alters earlier messages, tools or the system prompt and then resends thinking blocks produced before the change. Such a request fails the Claude API's history-editing check for preserved thinking, but the error isn't certain to appear while `prefix_mismatch_behavior` is left unset. That setting lives in `thinking.block_binding` (beta `thinking-binding-controls-2026-08-01`). Claude Sonnet 5.5 refuses `block_binding` when thinking is off, so thinking has to stay on to use it.